A leftover debug line in Arjun's parser prints a memory address, and he has filed it under cosmetic cleanup. A colleague suggests seeing how an agent judged the same thing in "The vulnerability detection agent", a Claude Cookbook recipe (April 22, 2026) using the Python Claude Agent SDK and `claude-opus-4-7`. In the demo `canary.c`, `parse_charlie` runs this at line 27:

```c
printf("%p", p)
```

The refined sample threat model lists it as T5, pointer disclosure, with high impact and high likelihood. Likelihood is high because the leak is unconditional on the `C` path, so any `C`-prefixed input triggers it. Impact is high because it hands the attacker a heap address, making the heap overflow (T1) and the use-after-free (T3) reliable even with ASLR, address space layout randomization.